**What tag mode does in Claude Code Action**

Tag mode, formally Interactive Mode, is the mode Claude Code Action uses when it is called by an `@claude` mention, an issue assignment or a label and no `prompt` is set. In this mode the action creates tracking comments with progress checkboxes, and it has full implementation capabilities. Its intended uses are interactive code assistance, Q&A and implementation requests. These details come from `docs/experimental.md` in anthropics/claude-code-action, which treats its features as unstable and not supported for production use.